**`/pdf-viewer:annotate`**

`/pdf-viewer:annotate` is a slash command in Anthropic's PDF Viewer plugin, found in the anthropics/knowledge-work-plugins repository. It walks through a PDF collaboratively. Claude proposes and applies markup, meaning highlights, notes and stamps, and works through the document section by section. The user reviews each batch of markup in the plugin's interactive viewer, so the annotation is done together.

```
/pdf-viewer:annotate
```